Skeptical of rules without evidence, the lead engineer of a wine-pairing concierge wants to know which Claude models the mid-chat switching behavior was actually seen on before she builds routing around it.

The behavior of preserved thinking under model switches, meaning what happens to replayed `thinking` blocks when another model takes over, was observed on the Claude API with four models:

- `claude-opus-5`
- `claude-opus-5-5`
- `claude-fable-5`
- `claude-fable-5-1`

The observations covered both `prefix_mismatch_behavior` modes, `"error"` and `"drop_block"`. As of 2026-09-03, switches returned 200 in each mode, and a block the current model could not read was dropped.

Anthropic's Preserved thinking page states the same rules. For a router that includes any other model, or to confirm the current rule, she should read that page, whose "Which model switches keep the reasoning on the Claude API" list shows which models read which blocks.